Spotlighting is a technique described in Anthropic's guide "Zero Trust for AI agents" as part of the Advanced tier of input sanitization, the highest of three tiers. It uses a known input schema, established earlier, to help a large language model (LLM) distinguish system instructions from user input. The user input is treated as the less trustworthy of the two.